**Two places to describe a Go tool parameter**

Text explaining what a parameter means can be attached to a struct field in either of two ways when tools are built for the Claude Go SDK's tool runner, the beta helper that runs tools during a conversation. It may share a tag with the other schema keywords, or it may get a tag to itself. The first field below does the former using `description=` inside `jsonschema:`. The second does the latter using `jsonschema_description`.

```go
A        int    `json:"a" jsonschema:"required,description=First number"`
Location string `json:"location" jsonschema:"required" jsonschema_description:"The city and state, for example, San Francisco, CA"`
```